`thinking.{type}.{field}: Extra inputs are not permitted` is a 400 `invalid_request_error` message from the Claude API. In it, `{type}` is the thinking type that the request chose, either `"disabled"` or `"between_tools"` (the Claude Sonnet 5.5 value), and `{field}` is the unwanted input: `display`, `budget_tokens`, or `block_binding`. Those types accept no such setting. Correcting the request means removing the extra input so that `thinking` carries `type` and nothing more:

```json
{
  "thinking": {"type": "disabled"}
}
```